One setting can cover refusal retries for everything that a Claude SDK client sends. A summarizer, a chat endpoint and a code helper that share a client all get the same treatment, and none of them contains retry code. This works because the retry is done by code wrapped around each request, which the SDK calls middleware. The specific middleware is client-side fallback, which is in beta and handles the SDK's beta Messages methods.